**Q: We already can't keep up with reviewing AI-written code. Who is supposed to check all of it as the volume grows?**

Anthropic's 2026 Agentic Coding Trends Report predicts that AI agents will take on much of that checking, and that this "agentic quality control" will become standard. Organizations would use AI agents to review large-scale AI-generated output, analyzing code for security vulnerabilities, architectural consistency and quality issues that would overwhelm human capacity. The report expects human oversight to shift from reviewing everything to reviewing what matters. Teams would build intelligent systems that handle routine verification and escalate genuinely novel situations, boundary cases and strategic decisions for human input, maintaining quality and velocity at the same time.